Moving a conversation from one Claude model to another, or between platforms, does not require stripping the earlier reasoning out of the history. The Claude API discards any block that the new model is unable to read, and no charge applies to a discarded block. The correct handling is to pass the thinking blocks, which hold Claude's pre-answer thinking, along exactly as they were received.